`ANTHROPIC_API_KEY` and `ANTHROPIC_AUTH_TOKEN` have no effect on the `AnthropicGoogleCloud` client from `@anthropic-ai/google-cloud-sdk`, the TypeScript SDK for Claude Models on Google Cloud (Anthropic managed). Profile config files are ignored as well. The client never uses the base Anthropic SDK's credential sources, and the Google bearer token is the only `Authorization` header it sends.